Labs with their own Python, R and shell scripts don't need to rebuild them to use Anthropic's science product, which can read those workflows, run them and build on them. Connectors, skills and plugins bring in electronic lab notebooks (ELNs), internal APIs and systems, bespoke pipelines and other tools already in use, and plugins are also the route for scientific platforms and domain-specific open models. Anthropic calls this product, Claude Science, a workbench on which specialized tools work together.